Reviewing security settings without altering them is possible for an agent on Claude Managed Agents (beta), Anthropic's hosted surface for server-managed stateful agents. The check is read-only, and the standard it applies is the "Secure your Managed Agents deployment" guide. To run it, a developer uses the `claude-api` Agent Skill that comes bundled with Claude Code and types `/claude-api managed-agents-secure`.